**If every AI agent in a group behaves reasonably, is the group as a whole safe? Has Anthropic written about that?**

Not necessarily. Anthropic's piece "The political economy of multi-agent governance" states that groups of AI agents can fail together even when each one acts sensibly, so sensible individual behavior does not rule out a failure at the group level. The piece looks at five classic failures of collective action. Anthropic says it observed four of those five in its own systems. It also tests potential mitigations, which it draws from the history of what it calls "multi-human systems." The piece is listed on the Claude Resources page at claude.com/resources.